`CLAUDE_CODE_CONNECT_TIMEOUT_MS` was removed from Claude Code in v2.1.186, and setting it is now a no-op. Before its removal, it gave the connect, TLS, and response-header phase of a streaming API request a timeout of its own. The variable to use in its place is `API_TIMEOUT_MS`. For the response-header phase of a streaming request specifically, the relevant variable is `CLAUDE_STREAM_FIRST_BYTE_TIMEOUT_MS`.

```bash
export API_TIMEOUT_MS="1200000"
claude
```